A field-inspection app runs on laptops at construction sites with patchy internet. Its Go code checks each failed Claude API call for `*anthropic.Error`, yet on site that branch never runs, and inspectors see a vague failure message.

In the Anthropic Go SDK, `*anthropic.Error` is the type for a non-success status returned by the API. Errors that don't come from the API have other types. If the SDK can't connect, for example, `errors.As` finds a `*url.Error`, which might wrap a `*net.OpError`.

The developer adds a second branch:

```go
var apierr *anthropic.Error
var urlErr *url.Error
if errors.As(err, &apierr) {
	fmt.Println("API error:", apierr.StatusCode)
} else if errors.As(err, &urlErr) {
	fmt.Println("Request failed:", urlErr)
}
```

Connection failures now land in their own branch. Because the `*net.OpError` isn't always there, the code checks for it separately before using it.